**Q: I run paid campaigns on a few different ad networks. Is there anything in the Claude marketplace that lets me handle them in one place just by typing what I want?**

Yes. Adspirer, also called Adspirer Ads Agent, is a plugin listed in the Claude marketplace for cross-platform ad management. It works with four advertising platforms: Google Ads, Meta Ads, TikTok Ads and LinkedIn Ads. You manage campaigns on those platforms through natural language, so a request such as setting up a new campaign is written as an ordinary sentence. The plugin connects to your advertising accounts through your Adspirer account.